**Does the tunnel proxy pick a default port and find its cert on its own?**

*I planned to write only my routes and let everything else fall back to defaults.*

Routes alone aren't enough. The MCP tunnel proxy (Claude Platform, research preview) has no default for its listener, and these four fields are required:

- `listen_addr`: the address and port to listen on.
- `tls.cert_file`: the path to the server TLS certificate.
- `tls.key_file`: the path to the server TLS private key.
- `routes`: the map of subdomain or full hostname to upstream URL.

One more field is conditionally required: `tunnel_domain` must be set when the keys in `routes` are bare subdomains such as `wiki`. Settings such as `log_level` and `shutdown_timeout` do have defaults and can be omitted.